**Q: I assume the PaidSync Google Analytics plugin for Claude only works if I connect it live to my GA4 account. Is that right? I'm also nervous about it changing things on its own.**

That assumption is mistaken. Google Analytics Skills by PaidSync.ai, a plugin in the Claude marketplace, can work in either of two ways: from your Google Analytics 4 (GA4) exports, or live through the PaidSync connector bundled with the plugin. A live connection is one option and exports are the other. On your second concern, the plugin's listing says that "the skills ask for your approval before any change," so by its account you approve a change before it is made.